# How to turn on auto caching in the Claude API (Python SDK)

Prompt caching lets Claude reuse a prompt prefix that it has already processed. The API stores the prefix temporarily on the server, so unchanging content such as a system prompt and tool schemas is not billed at the full input price on every turn. Reuse lasts only as long as the prefix block stays the same. The end of the static prefix is declared with a marker called a breakpoint, placed after it.

**1. Add the top-level parameter.** Auto caching is the simplest starting point. In this code, `MODEL`, `SYSTEM_PROMPT` and `TOOLS` stand for your own model ID, prompt text and tool definitions.

```python
import anthropic

client = anthropic.Anthropic()
messages = [{"role": "user", "content": "Is this loss covered under the policy?"}]

r = client.messages.create(
    model=MODEL,
    max_tokens=512,
    system=SYSTEM_PROMPT,
    tools=TOOLS,
    tool_choice={"type": "none"},
    messages=messages,
    cache_control={"type": "ephemeral"},
)
print(r.usage)
```

**2. Let the API place the breakpoint.** It sets a single one after the last cacheable block and slides it forward as the conversation gets longer.

**3. Keep the tools in the request, even for a prose answer.** Sending `tool_choice={"type": "none"}` alongside `tools` leaves the definitions in the cached prefix while Claude replies in text instead of calling a tool.

**4. Send a follow-up and read the usage.** Append the assistant reply and a new user message, then call again. On a cache hit, the cache-read token count covers the whole earlier prefix. A count stuck at zero means that caching is off or that the prefix changed between calls. Auto caching pays off only when the prefix is actually stable.